**Q: Writing an allowlist so that we only enable fallback credit where it's supported. Is `claude-sonnet-5-6` in? What else?**

It is. Fallback credit, the Claude Platform beta (`fallback-credit-2026-07-01`) that bills a refused request's cached tokens at read prices when you retry on another model, lists ten supported model IDs across four families:

- Fable: `claude-fable-5-2`, `claude-fable-5-1`, `claude-fable-5`
- Mythos: `claude-mythos-5-2`, `claude-mythos-5-1`
- Opus: `claude-opus-5-6`, `claude-opus-5-5`, `claude-opus-5`
- Sonnet: `claude-sonnet-5-6`, `claude-sonnet-5-5`

Copy the strings exactly. Being on a listed model isn't enough to get a credit token, though: the request also has to be sent with the beta, because a refusal carries a token only when its request had it.